An organization that wants a single data retention period for its Claude use, applied across the whole organization, needs someone in the Primary Owner or Owner role to set it. People in those two roles can define the organization-wide period on the plan for which Anthropic describes this control, the Claude Enterprise plan.